**DNS and TCP pass, TLS fails. Where do I look?**

*Running `doctor` on the tunnel client for a Claude Enterprise MCP tunnel. Only the TLS check fails, and I don't know our network well enough to guess why.*

Ask whoever runs the network one question: does a forward proxy intercept TLS on this tunnel client's outbound path?

If it does, apply the fix listed for the error `certificate signed by unknown authority`. If no forward proxy intercepts TLS, check the firewall.

The forward proxy in that question belongs to your network. The tunnel stack's own proxy, `mcp-proxy`, is covered by a separate `doctor` check called `local proxy`, and a failure there is traced through that proxy's logs. This TLS guidance is the same for Helm and Docker Compose installs.